**Code review: a weekly summary of content shared outward**

This Python change defines the values that a reporting script passes to the `activity_types[]` filter of the Claude Compliance API endpoint `GET /v1/compliance/activities`, along with a label for each.

```python
LABELS = {
    "claude_artifact_sent_to_partner": "Files imported by partners",
    "claude_artifact_partner_send_requested": "Copies made by Claude",
    "claude_chat_snapshot_viewed": "Snapshot views by signed-in users",
    "claude_artifact_invite_created": "External invitations",
}
```

**Line 2.** The label overstates the event. This type says a member used "Send to …" to expose a file exported from an artifact over a temporary link for a partner, meaning a third-party application in Claude's connector directory. It is written once per send, in the artifact owner's organization with the sending member as actor, regardless of whether the partner retrieved anything. Neither the partner's import nor the file's name and contents are captured. Please rename it "Sends to partners".

**Line 3.** This is a request, made through "Send to", for Claude to create a copy in a partner application, and it is logged whether or not Claude made the copy. Because the member's Claude app does the reporting and some requests may go unrecorded, the figure can undercount.

**Line 4.** Views of a chat snapshot include public, unauthenticated ones as well as authenticated ones. Add `claude_chat_snapshot_created` (created or shared) and `claude_chat_snapshot_deleted` (deleted or unshared) so that the summary shows when sharing began and ended.

**Line 5.** Invitations to people outside the organization have four types. Add `claude_artifact_invite_accepted`, `claude_artifact_invite_revoked` and `claude_artifact_invite_role_updated`. All four land in the artifact owner's organization.